# Archiving a vault credential in the Claude API (beta)

A vault in the Claude API is a container that stores credentials, and each credential is addressed through the vault that holds it. The Archive a Credential endpoint follows this nesting. A client archives one credential with a `POST` request to this path:

```
POST /v1/vaults/{vault_id}/credentials/{credential_id}/archive
```

Both placeholders are path parameters of type string. `vault_id` identifies the vault that contains the credential, and `credential_id` is the unique identifier of the credential to archive. A caller needs both values before it can build the URL.

Three headers are listed for the endpoint, and all three are optional:

| Header | Type |
|---|---|
| `anthropic-version` | string |
| `anthropic-beta` | array of AnthropicBeta values |
| `anthropic-workspace-id` | string |

The endpoint belongs to the beta API. Anthropic's example requests for it send two of these headers on every platform shown: `anthropic-beta: managed-agents-2026-04-01` and `anthropic-version: 2026-10-21`. The third header, `anthropic-workspace-id`, appears in the example for Claude Platform on AWS.

A successful call returns a `BetaManagedAgentsCredential` object, the API's representation of a credential stored in a vault. Sensitive fields are never returned in responses. Code that archives a credential can therefore read descriptive data about it from the response, but it cannot read the secret from that object.